**Writing notes right after setting up an encryption key**

On Monday morning a developer for a restaurant reservations platform finishes setting up his organization's own encryption key. He plans to spend the afternoon signing off on security controls in claude.ai, expecting every note to fall under the new key.

His setup is customer-managed encryption keys (CMEK). The sign-offs are attestations on the Security posture page in claude.ai, and each note is a comment, the written answer saved with an attestation. With CMEK, comments are stored encrypted with the organization's key.

The key might not take effect as soon as it is set up. A comment saved before the key takes effect stays under Anthropic's key. If he wants his comments under the organization's key, he waits until it has taken effect before saving them. The attestation's fields are not encrypted with his key in either case.